**What a beta Files call needs besides the beta namespace**

Restricting a Files API list to a single session's files works under a Managed Agents beta header, using the `scope_id` parameter. Like any Files feature in beta, it takes two steps in an Anthropic SDK: make the call on the beta namespace (`client.beta.files` in Python), and pass the feature's beta name. That name goes in `betas` for Python, TypeScript, PHP and Ruby, in `Betas` for C# and Go, through `.addBeta()` for Java, and through `.add_beta()` for Rust.